# Reference card: eligibility for Resumable Messages

Resumable Messages lets a Claude request pause before the turn is done and continue later with a token.

**Status.** Beta. Header: `resumption-2026-10-08`. It is provided under your agreement with Anthropic (the Commercial Terms of Service, for example) and the Beta Services section of the Service Specific Terms.

**Precedence.** When a request enables it, the resumption rules for SDK helpers, tools, message threads, Message Batches and other features supersede those features' usual steps for the same stop.

**SDK entry point.** Pass `resumption` through the beta Messages methods. A tool runner stops at `max_tokens` or the server timeout unless automatic resuming is in use.

| Platform (all beta) | Restriction |
|---|---|
| Claude API | None listed |
| Claude Platform on AWS | None listed |
| Amazon Bedrock | Unavailable in AWS GovCloud |
| Amazon Bedrock (bedrock-runtime) | InvokeModel only, not Converse; unavailable in AWS GovCloud |
| Claude Models on Google Cloud (Anthropic managed) | None listed |
| Claude Models on Google Cloud (Google managed) | None listed |
| Microsoft Foundry | None listed |

| Family | Supported model IDs |
|---|---|
| Fable | `claude-fable-5`, `claude-fable-5-1`, `claude-fable-5-2` |
| Mythos | `claude-mythos-5`, `claude-mythos-5-1`, `claude-mythos-5-2` |
| Opus | `claude-opus-4-8`, `claude-opus-5`, `claude-opus-5-5`, `claude-opus-5-6` |
| Sonnet | `claude-sonnet-5`, `claude-sonnet-5-5`, `claude-sonnet-5-6` |
| Haiku | `claude-haiku-5-5` |

Fourteen models are supported in total. `claude-opus-4-8` is the only one with a 4-series ID, and `claude-haiku-5-5` is the only Haiku model.